Troubleshooting an nCino setup can mean looking at validation rules, feature flags or system properties, or examining flows, FlexiPages and Apex classes. Claude can inspect configuration of these kinds on an administrator's behalf once it is connected to the nCino environment. That connection comes from the nCino MCP, a Model Context Protocol connector available through the Claude marketplace.